**Task budget field names across Claude SDK languages**

`task_budget`, the advisory token budget for an agentic loop in the Claude Messages API (beta header `task-budgets-2026-03-13`, supported models only), sits inside `output_config`. That snake_case spelling is the one used in Python. Four SDKs spell the names differently:

| SDK language | Container | Budget field | Total field |
| --- | --- | --- | --- |
| Python | `output_config` | `task_budget` | `task_budget.total` |
| Java, PHP | `outputConfig` | `taskBudget` | `taskBudget.total` |
| C#, Go | `OutputConfig` | `TaskBudget` | `TaskBudget.Total` |

All rows refer to the same setting.